To show that Anthropic has confirmed who a plugin's developer is, the Claude marketplace labels the plugin with the developer tier Verified. The label concerns the identity of the developer behind the plugin. One plugin holding this tier is the bundle of 14 Clarity skills that Automations.app publishes under the name Microsoft Clarity Skills - Automations.app.